On a freshly set-up laptop, Kwame tried to review a teammate's pull request in its own checkout with Claude Code. The command `claude --worktree "#88"` ended at once with `Error creating worktree: Failed to fetch PR/MR #88`, and he was never asked for his SSH passphrase.

To build a worktree (a separate working directory) from a pull request or merge request, Claude Code fetches the change from `origin`, and that fetch never waits for terminal input. If git or ssh would ask for a password, a key passphrase, or confirmation of a new SSH host, the fetch fails and Claude Code exits with `Error creating worktree: Failed to fetch PR/MR #<number>`.

A key held by `ssh-agent` still works. Kwame loads his key into `ssh-agent`, runs `git fetch` once by hand so the new host gets recorded, and then repeats the `claude --worktree "#88"` command.